For detailed documentation of the Claude 4 models, one link is enough: https://www.anthropic.com/claude-4-system-card. Anthropic covers these models together in one document, and the address contains the number 4 with no individual model name beside it. On the Model cards page of the Claude Platform documentation, the entry to look for is the Claude 4 System Card.